**Q: Quick one: what does the claude-for-legal privacy plugin's watch list say about confusing consent screens?**

It covers them under dark patterns. The Privacy Currency Watch, a reference file in the privacy-legal plugin of Anthropic's claude-for-legal repository, identifies dark patterns as an FTC enforcement trend and describes the FTC's pattern of treating confusing consent flows as deceptive. The entry advises verifying the FTC's current enforcement posture before relying on that description. It appears alongside two other FTC trends in the file, undisclosed data sharing for AI training and an expansive reading of the Health Breach Notification Rule. The file was last verified on 2026-05-10.